A solo developer running a recipe website has a sticky note on his monitor reminding him to ask Claude Code to review yesterday's changes each morning. Some mornings he skips it. Scheduled tasks in Claude Code remove the need for the note, because they run prompts on a recurring schedule. The trigger is the schedule itself, and setup consists of picking a frequency. The scheduling options cover three places where Claude can run: the CLI, Claude Code Desktop, or the cloud. They are best for recurring automation, and a daily review like his is a typical use. For work that should start in response to an outside event, such as a CI failure or a chat message, Claude Code offers Channels, which push events into a session.